**The Role dropdown in Claude for Government**

The **Role** dropdown appears on each user's card on the Claude for Government **Users** page and changes that person's role, which governs what they can do in the admin portal. A change made there applies immediately. For example, a User promoted to Owner can open the admin portal as soon as they refresh.